**Q: How do I run a fair test of effort settings, and should it come before or after trying an advisor model?**

Before. Sweep Claude's effort parameter, which controls how much thinking, tool calling, and self-verification the model does, on your current model first. Take a sample of your own traffic and run it at two or three levels. The resulting curve of score against cost is the baseline that any multimodel strategy, such as an advisor or an orchestrator, has to beat.

For fairness, give each level its own session. Changing top-level effort in the middle of a session invalidates the prompt cache, which distorts the comparison between levels.